The OKX-Global-ATK-Simple plugin for Claude reaches beyond price data from the OKX crypto exchange. Its read-only connector can scan news and X posts with sentiment scoring, and it can view the macro economic calendar. Both functions appear in the plugin's Claude marketplace listing, whose summary names news as one of the areas covered.